A training coordinator is writing onboarding notes and wants to state which Claude model new conversations begin with. Screenshots from two colleagues show different models, so she asks an administrator for the official answer.

The administrator can call the Compliance API's GET `/v1/compliance/organizations/{organization_id}/settings` and read the `default_model` setting. It reports the organization-wide default model and the effort level that new conversations start with.

The differing screenshots have possible explanations. A custom role's own default replaces the organization's default for that role's members. In unified Chat and Cowork, efficient mode or the model router replaces it. The notes should therefore call the value the organization-wide default and not promise it to everyone.

The setting may also be missing from the response. `default_model` is omitted when there is no single organization-wide default, or when the default is not a publicly available model.